# Worked Example: Counting Back from a September MCP Release

A working group wants a rough calendar for a September release of the Model Context Protocol (MCP) specification. MCP releases come out twice a year, six months apart, generally on the last Tuesday of March and of September, so the group assumes a late-September date and subtracts each milestone interval.

| Time before release | Approximate point | What happens |
| - | - | - |
| 8 months | Late January | Planning starts. Core Maintainers propose a roadmap and collect feedback from maintainers and working groups. |
| 6 months | Late March | Core Maintainer review opens, priorities are published, and scheduled reviews of SEPs (MCP specification proposals) begin. |
| 2.5 months | Mid-July | Soft freeze closes review and fixes the scope. |
| 2 months | Late July | Planning for the following release begins. |
| 1.5 months | Mid-August | Tier 1 SDKs publish betas that support the frozen specification. |
| 0 months | Late September | The release is published. |

The middle column is only an estimate; release managers publish the exact dates.

For proposal authors, the soft freeze is the deadline that matters. A SEP is included only if it has reached Final status and been merged by then, and at that point release managers publish both the frozen scope and the list of deferred proposals.

The table also shows the overlap. The September cycle runs eight months and begins about two months before the March release ships, just as the next March cycle begins two months before September's.

On release day the group can expect the specification, release notes, implementation and migration guidance, and an SDK readiness summary. The new version takes that day's date as its name, in `YYYY-MM-DD` format.